Self-hosted Claude Managed Agents is available by request, and the request goes to your Anthropic account team. Access is associated with Claude Console organizations, so your organization may have it already. A person who belongs to such an organization can sign in to the Claude Console at platform.claude.com and switch to that organization.